**Onboarding memo: how our build agent gets permission to act**

Welcome to the team. Our build agent runs on Claude Managed Agents (beta), and we create it with the Python SDK:

```python
agent = client.beta.agents.create(
    name="Build Agent",
    model="claude-opus-5-6",
    tools=[
        {
            "type": "agent_toolset_20260401",
            "default_config": {"permission_policy": {"type": "auto"}},
            "configs": [
                {"name": "bash", "permission_policy": {"type": "always_ask"}},
            ],
        },
    ],
)
```

Every `bash` call waits for one of us to approve it. The remaining tools in the agent toolset fall under `auto`, where the server does the checking.

`auto` makes its decision call by call. Before a call runs, the server looks at the tool, the input, what the agent called earlier, and our intent. Safe calls are allowed, high-risk calls are denied, and calls it cannot decide on pause for us. Nobody reviews an allowed call, and its effects might be permanent, which is why `bash` keeps a human in front of it.

Intent means what we post in `user.message` events, and a clear request there can get a call allowed that would otherwise be denied. Tool results, fetched webpages, MCP server responses and messages between session threads are not counted as intent. The server can still read them, though, and they can sway a later decision. Certain calls are rated high-risk whoever requests them.

When you see a high-risk denial, don't look for an override, because the client has none. The agent receives a tool result with `is_error` set to `true` and the text `Permission to use {tool_name} has been denied.`, and the session carries on.